**Q: I came across something called HyperFrames in the Claude marketplace. What is it?**

HyperFrames by HeyGen is a connector for video work, listed in the Claude marketplace. HeyGen sums up its purpose in one line: "Edit videos, build motion effects, hooks and captions with Claude." In practice that covers two kinds of work. The first is editing video itself. The second is building the elements that go with it, namely motion effects, hooks and captions. HeyGen is the company behind HyperFrames, and its marketplace page has an "Add to Claude" link for connecting it. HeyGen's description says that Claude can now edit a user's video with HyperFrames.